After drafting a twelve-step procedure for preparing grant budgets, a nonprofit coordinator wonders where the steps should be written and at what point Claude will actually read them.

In a Claude skill, a folder of instructions with a required SKILL.md file, the full instructions and guidance belong in the SKILL.md body. Anthropic's "Complete Guide to Building Skills for Claude" calls the body the second level of progressive disclosure, the three-level system by which skills are loaded. The body is loaded when Claude thinks the skill is relevant to the current task. That differs from the first level, the YAML frontmatter, which is always in Claude's system prompt and carries just enough for Claude to know when the skill should be used. The coordinator's twelve steps go in the body and enter context once Claude judges the skill relevant.